**Q: I'm poking around the Zoom plugin for Claude. If I ask it something about embedding Zoom meetings in a Mac app, where does it look first?**

The Zoom plugin, which sits in the `partner-built` folder of Anthropic's `knowledge-work-plugins` GitHub repository, has a short file for this case: `skills/meeting-sdk/references/macos.md`, titled "Meeting SDK (macOS) Pointers". It describes itself as a "Stable pointer for macOS Meeting SDK questions." Its first instruction is to start at `../macos/SKILL.md`, the macOS skill file within the Meeting SDK skill. The pointer file itself is brief. Beyond that starting link, it holds a list of common question patterns and a few lines of practical guidance.